On a support rotation, Dede sees Claude quote HTTP 403 `request blocked: no rule` in a Slack thread. A colleague insists it's because a freelancer joined the channel last week, and wants to move the whole conversation elsewhere.

The colleague may be right, but in Claude Tag that reason has more than one meaning. A reason beginning `request blocked: no rule` can mean that a federated connection (a gateway, AWS role, Google Cloud identity, or authorization server connected through **Federated agent access**) isn't usable in a channel with guests or a shared channel. The same reason also appears when the host Claude tried to reach isn't allowed.

Dede checks both possibilities: whether the channel includes a Slack guest or is shared with another company or across workspaces, and whether the request's host is allowed. Messages beginning "request blocked" are deliberate refusals, so retrying won't help in either case.